For the EU, the hiring-review skill in Anthropic's employment-legal plugin (anthropics/claude-for-legal) states that at-will employment, meaning termination by either party without cause or notice, does not exist. Termination there requires cause and notice, the skill says, and often works council consultation or collective redundancy procedures. It notes that offer letter requirements vary by member state, although notice periods and written particulars are standard.